**Worked example: matching a research question to Enrichr MCP Server's features**

Suppose a biologist wants to run gene set enrichment analysis from Claude and is reading the Claude marketplace listing for Enrichr MCP Server, a Model Context Protocol (MCP) server by Tianqi Tang that uses the Enrichr API. She has three needs and checks each against the listing.

Her first need is to look at pathways, diseases and drugs together. The feature called "Multi-Library Enrichment Analysis" covers this case, since it queries multiple Enrichr libraries simultaneously. A second feature, "Comprehensive Library Support", confirms that those categories are reachable: the server has access to hundreds of gene set libraries, among them GO (Gene Ontology), pathways, diseases, tissues and drugs.

Next, she wants an analysis focused on biological processes. The feature list answers with "GO Enrichment Analysis", described as a specialized tool for GO Biological Process enrichment analysis.

Her last need is to know which tool names the plugin lists. The Tools section of the listing contains exactly two:

```
enrichr_analysis
suggest_libraries
```

She notes one gap in what she has read. The GO Biological Process capability appears among the features, while the Tools section gives only `enrichr_analysis` and `suggest_libraries`, and the listing does not state which tool name corresponds to that feature.